The `/draft-response` skill in Anthropic's customer-support plugin, kept in the anthropics/knowledge-work-plugins repository, drafts customer-facing replies and sizes each one to its channel. A chat or IM reply runs 1-4 sentences and gets to the point immediately. A support ticket response is 1-3 short paragraphs, structured and easy to scan. An email is capped at 3-5 paragraphs, with the instruction "Respect their inbox."